# How to create a Managed Agents vault with curl

These steps create a vault, the credential store for agents in the Claude API's Managed Agents beta, by calling `api.anthropic.com` directly.

**1. Choose a name.** The body parameter `display_name` is required. It is a human-readable string, and its length has to fall between 1 and 255 characters, so an empty string does not qualify.

**2. Set the headers.** The request below sends `Content-Type: application/json` for the JSON body, `anthropic-version: 2026-10-21` for the API version, and `anthropic-beta: managed-agents-2026-04-01` for the Managed Agents beta. The API key travels in the `Authorization` header as a bearer token, read from the `ANTHROPIC_API_KEY` environment variable.

**3. Send the request.** Create a Vault is a `POST` to `/v1/vaults`:

```bash
curl https://api.anthropic.com/v1/vaults \
    -H 'Content-Type: application/json' \
    -H 'anthropic-version: 2026-10-21' \
    -H 'anthropic-beta: managed-agents-2026-04-01' \
    -H "Authorization: Bearer $ANTHROPIC_API_KEY" \
    -d '{
          "display_name": "Example vault",
          "metadata": {
            "environment": "production"
          }
        }'
```

The `metadata` map in this body is optional, and a request that carries only `display_name` is complete.

**4. Read the ID from the response.** The call returns a `BetaManagedAgentsVault` object. Its `id` field is the unique identifier of the new vault and starts with `vlt_`, for example `vlt_011CZkZDLs7fYzm1hXNPeRjv`. The name from step 1 comes back in the object's `display_name` field, but the `vlt_` value is the field that is defined as unique.